SEP-1302, created on 2025-08-05 for Model Context Protocol (MCP) governance, introduced the formal concept of facilitators and optional maintainers in groups, along with the right of community moderators to retire groups. A facilitator is an informal role that shepherds or speaks for a group, and a maintainer is an official representative from the MCP steering group. The change responded to the many working groups in the old Community Working Group (CWG) and Steering models that had gone stale. With at least informal leadership in each group, a moderator can easily decide to retire it if everyone agrees to proceed.